**How to add Claude to a Swift app with Claude for Foundation Models (beta)**

Claude for Foundation Models is the Swift package that lets Apple's Foundation Models framework use Claude. These steps go from an empty project to a first response.

1. Check the toolchain. You need Xcode 27 (beta) and a target of iOS 27, macOS 27, visionOS 27, or watchOS 27. All four are betas, and they are the releases in which Foundation Models supports server-side language models.

2. Declare the dependency in `Package.swift`:

```swift
dependencies: [
  .package(url: "https://github.com/anthropics/ClaudeForFoundationModels.git", from: "0.1.0")
]
```

   In Xcode, the equivalent is **File** > **Add Package Dependencies…**, where you enter the repository URL.

3. List `ClaudeForFoundationModels` among your target's dependencies.

4. Get a credential. Shipped apps use App Attest or a proxy on your own back end, but App Attest does not function in the Simulator. To develop without it, create a Developer API key scoped to one workspace in the Claude Console.

5. Import both modules, build a `ClaudeLanguageModel` (the package's entry point), and hand it to a session:

```swift
import FoundationModels
import ClaudeForFoundationModels

let model = ClaudeLanguageModel(
  name: .sonnet5,
  auth: .apiKey(ProcessInfo.processInfo.environment["ANTHROPIC_API_KEY"] ?? "")
)

let session = LanguageModelSession(model: model)
let response = try await session.respond(to: "Suggest three names for a hiking app.")
print(response.content)
```

The key comes from the `ANTHROPIC_API_KEY` environment variable, and the reply is read from `response.content`.